Chefs at a restaurant group type a fragment such as "men" into a filter box to find their menu-planning agent's notes. The backend forwards the fragment as `path_prefix`, along with `depth=3`, when listing a Claude Managed Agents memory store.

Neither value fits the rules of the `agent-memory-2026-07-22` beta header, added on July 2, 2026. Under it, `depth` accepted only `0`, `1`, or omission, and anything else returned a `400` error. The `path_prefix` value had to end with `/`, and it matched whole path segments instead of a substring. A request that follows both rules looks like this:

```
GET /v1/memory_stores/{memory_store_id}/memories?path_prefix=/menus/&depth=1
anthropic-beta: agent-memory-2026-07-22
```

Staying on `managed-agents-2026-04-01` only postponed the work, because that header was scheduled to adopt the same list behavior on July 22, 2026. Sending both headers to a memory store endpoint returns a `400`.